**Q: Bedrock is an AWS service, so `AnthropicAwsClient` must be the C# class for calling Claude on Bedrock, right?**

No, those are two different clients in the Anthropic C# SDK. The Bedrock client is called `AnthropicBedrockMantleClient`, with "Mantle" in the middle of the name, and its namespace is `Anthropic.Bedrock`. `AnthropicAwsClient` is another class, found in `Anthropic.Aws`.

```csharp
using Anthropic.Bedrock; // AnthropicBedrockMantleClient
using Anthropic.Aws;     // AnthropicAwsClient
```

Packaging follows the same split: each of the two platform clients comes as a separate NuGet package. For your Bedrock project, install the package that provides `Anthropic.Bedrock` and use `AnthropicBedrockMantleClient`. If you search for the class, include "Mantle" in the name you type.